**Q: I know exactly what my creative problem is. What comes next in Claude Academy's AI Fluency for Creative Work course before I assign anything to AI?**

Your next step is Platform Awareness, which means understanding the AI tool itself. It is the second of the three components of Delegation, the course's term for deciding what work to hand over. It sits after Problem Awareness, which you have already covered, and before Task Delegation, where the work gets assigned. The course gives a simple reason for this placement: if you do not understand a tool, you have no basis for choosing what to give it.